**I switched off "Respond in all channels" and Claude is still replying in #design. Shouldn't the top-level switch override everything?**

It works the other way around. In Claude Tag, a channel's own setting wins over an off setting above it, and **Respond in all channels** leaves Claude active in workspaces and channels whose own switch is on. Check the pages for #design and its workspace under **Claude's access > Channels**. A page with its own setting shows **Set for this channel** or **Set for this workspace** under the switch.

Click the **Use inherited setting** link beside that line, and the workspace or channel follows the off state on the **Slack** page. Reset every such override when limiting Claude to chosen channels, then turn on only the channels you want.